Under 300 characters, warm, personal and without a pitch: that is the limit set for a LinkedIn message. It is drafted alongside an email (subject plus three to five sentences) and a call script, which runs from a 1–2 sentence opening through a 2–3 sentence value bridge explaining why now, tied to a signal, to one low-friction ask like a 15-minute call. Cold or executive outreach gets a more formal tone, and inbound or community signals get a conversational one. The Common Room plugin's compose-outreach skill requires all three labeled drafts, following `references/outreach-formats-guide.md`.